A backend developer at a logistics firm had built several agents on Anthropic's platform and wanted to know whether she could see what they did step by step, rather than only reading their final answers. On October 14, 2026, Anthropic announced agent observability on the Claude Platform, which addresses that need. The announcement introduced OpenTelemetry traces, often shortened to OTel traces, from three places: Claude Managed Agents, the Messages API, and Anthropic SDKs. A trace is a record of the steps an agent takes, such as its turns, model calls and tool use. Because her agents were built on these parts of the Claude Platform, the announcement covered her case. At the time of the announcement, the feature was in public beta.